**Outcome-style prompts for Claude**

An outcome-style prompt states the goal, the constraint and what success looks like. It leaves the method to Claude and asks Claude to explain its approach. AI Fluency for Scientists (beta) on Claude Academy gives this example about primary cilia, the antenna-like structures on cells:

```
I'm planning a focused genetic screen to learn what controls primary cilia formation in human cells. The screen is expensive, so I can only test 15 genes. It will be a success if the genes turn out to matter and at least some of them are new to the field.

Choose the 15 genes however you think best. Give me a table with a one-line reason for each, and tell me how you went about it.
```